A "bound to a different conversation" 400 error from Claude Sonnet 5.6 points to an edit in the conversation's history. The request returned a thinking block to the Messages API, and something preceding that block differed: the system prompt, the tool definitions or one of the prior messages. Rejecting such a request is the default behavior. The verification that caught the difference is called the prefix check.